**Is the Claude Academy course "Introduction to subagents" right for you?**

"Introduction to subagents" is a Claude Academy course about delegating tasks to Claude Code subagents, the isolated assistants that work in their own context windows and return focused summaries. It has 4 lessons and takes 45 minutes. It offers no completion badge, so it does not suit someone whose aim is to earn one.

The course fits if any of these needs match yours:

- **You want to understand the mechanism.** The course explains how subagents work: how Claude Code spins up a separate context window, how inputs flow in, and how summaries come back.
- **You want subagents of your own.** It shows how to create custom subagents by asking Claude to write them, with code review and documentation generation as example workflows.
- **You want subagents that you can depend on.** One of its goals is designing reliable subagents.
- **You are unsure when to delegate.** It teaches how to decide when subagents help most and how to recognize the common anti-patterns to avoid.

People who run long Claude Code sessions have a particular reason to spend the 45 minutes, since subagents rank among the most practical ways to get more out of longer sessions.